An events company runs a venue-finding agent on Amazon Bedrock, and its developer, Luca, wants to check where the agent's web searches assume the user is. He also needs the format of each value so that his dashboard labels it correctly.

Luca can read the Managed Agents agent through `anthropic_beta_bedrock_agent`, a data source of the Anthropic Terraform provider. The block `tools.agent_toolset_20260401.configs.web_search.user_location` holds the approximate user location for search result localization, in four read-only strings. `city` gives the city name, and `region` gives the region or state name. `country` is a two-letter ISO 3166-1 country code in uppercase, not a full country name. `timezone` is an IANA timezone identifier, for example "America/Los_Angeles".

His dashboard should therefore expect names for the city and region, two capital letters for the country, and an IANA identifier for the timezone.